A help-desk lead at an engineering company hears about failed checks and broken installs only when an employee opens a ticket. He'd like to see them centrally first.

His company runs Claude Desktop on third-party (3P) and exports telemetry to its own OpenTelemetry collector. The application's own events arrive there on the stream whose `service.name` is `claude-desktop`, so that is the stream to alert on. Its events include:

* `desktop_ssh_sandbox_check_failed`
* `desktop_ssh_policy_check_failed`
* `desktop_local_policy_check_failed`
* `builtin_m365_call`
* `custom3p_token_limit_reached` (Claude Desktop 20.12914.0 or later)
* `lam_vm_edr_extension_install_completed`
* `lam_vm_edr_extension_install_failed`

He can build alerts on the names that end in `_failed`. The `otlpDesktopLogLevel` key sets this stream's log level, and setting it to `off` stops all of the desktop application's own events.